# Which Claude Code surface got what on December 10, 2026

The Claude Code 2.1.345 release (December 10, 2026) spread its additions over several surfaces. This comparison sorts some of them by where you work.

| Where | Addition | Condition |
|---|---|---|
| Claude Code on the web | A message box in a running subagent's panel | Most new cloud and Remote Control sessions; Remote Control needs Claude Code v2.1.339 or later |
| Remote Control | The Fast mode switch in the model menu at claude.ai/code | Sessions where fast mode is available; needs Claude Code v2.1.340 or later |
| VS Code | Tools for Claude to see recent terminal commands with their output and to list open tabs | Permission rules can make each ask, or turn it off |
| `/workflows` | Press `p` to resume | Workflows that failed or that you stopped |

The two Remote Control features have different minimum versions. Version 2.1.339 meets the requirement for the subagent message box but falls short for the Fast mode switch, which needs 2.1.340.

Before using that switch, subscribers should know that fast mode draws from usage credits. The same release added a notice saying so, which appears in `/fast` and at startup when fast mode is on.

Resuming a workflow keeps completed work: agents that had already finished are not run a second time.

The VS Code tools help when you want Claude to look at a command that you just ran in the terminal. A permission rule lets you require a prompt for a tool or disable it.